**My coverage list has about 70 companies. Can the S&P Global funding-digest skill send them all in one funding query?**

The skill tells Claude to split a list that size. The funding-digest skill, part of the partner-built S&P Global plugin in the anthropics/financial-services repository, treats 50+ companies as a large universe and processes it in batches of 15–20. When a batch finishes, Claude is to look for companies that came back with empty results and run them through the fallback steps, such as retrying with the legal entity name or the `company_id`. Only after that check does it move on to the next batch.